Moving a workload with a large tool library into batch requests does not mean giving up on-demand tool loading. Imagine many Claude API requests that share hundreds of tool definitions, of which any single request needs only a few. Claude can still search that catalog and pull in just the relevant definitions, because the tool search tool is allowed in requests submitted through the Message Batches API.